A dental-office software vendor ships one agent that reads the screen and fills in appointment forms. Some customers are served through the Claude API and others through Amazon Bedrock. With the model set to Claude Fable 5.2, the Bedrock deployments run and the Claude API ones fail.

The agent declares `computer_20251124`, the earlier computer use tool. Claude Fable 5.2 and Claude Mythos 5.2 support computer use through the `computer_toolset_20260801` toolset, and a request that declares the earlier tool returns a 400 `invalid_request_error` on every platform except Amazon Bedrock.

On Amazon Bedrock both models still accept the earlier tool. With the InvokeModel API, the request body carries the beta value:

```json
"anthropic_beta": ["computer-use-2025-11-24"]
```

The Claude API deployments have no such option, so they need to migrate from `computer_20251124` to the toolset.